`output_format` is the older parameter that code from Claude Opus 4.5 or earlier must replace when migrating to Claude Fable 5.2. The new name is `output_config.format`, written `output_config.format_` in Ruby, `outputConfig.format` in Java and PHP, and `OutputConfig.Format` in C# and Go. Organizations that use customer-managed encryption keys are the exception: they send neither parameter and validate the JSON in their own code.